When two projects in Claude Desktop on 3P both cover the folder where a Code session runs, the session can end up with no project cost labels at all. That always happens before Claude Desktop 20.12914.0, and from 20.12914.0 onward it happens when the two projects share the same folder. Otherwise, in those newer versions, the project with the nearest folder supplies the labels. This is how usage tags, a beta feature, resolve overlapping projects.